**Why did my "Custom" members flip back to another role?**

*I set a bunch of people to Custom in Claude Enterprise a while ago. Later we turned on group mappings with our SCIM sync, and now they've lost it.*

That is expected behavior. Once SCIM directory sync and group mappings are both enabled on a Claude Enterprise plan, the sync owns each member's role. A member who was set to "Custom" before group mappings were enabled goes back to their mapped role at the next full sync. The exception is a member who belongs to an identity provider (IdP) group that is mapped to "Custom." To keep these people on custom roles, put them in an IdP group with that mapping.